**Telling Claude Code which infrastructure is yours**

For the classifier in Claude Code's auto mode to treat your repos, buckets, and domains as inside your environment, it needs a description of the infrastructure you trust. That description is a set of environment entries stored in the field `autoMode.environment`. When you'd like those entries generated, run the Claude Code command built for that job, `/auto-mode-setup`.